**Every time our backend has fresh state to tell Claude about, we rewrite the `system` parameter, and our prompt cache stops helping. Is there another channel for those updates?**

Yes, on models that support it. The Claude API accepts a mid-conversation system message: an entry of the form `{"role": "system", ...}` appended to `messages`. It is meant for operator instructions that arrive during a conversation, such as injected state or a mode switch.

Prompt caching is a prefix match, so editing the top-level `system` invalidates everything after the change. Appending the entry leaves the cached prefix intact, and the entry carries operator authority.

Place it after a user message (or an `assistant` message ending in server-tool use), as the last entry or followed by an `assistant` turn, and never as `messages[0]`. Unsupported models return a 400.